# Questions and answers: Tasks in MCP's Multi Round-Trip Requests proposal

**Which mechanism lets a persistent MCP tool ask for more information?**
In Model Context Protocol proposal SEP-2322 (Multi Round-Trip Requests, created 2026-02-03), the persistent tool workflow uses MCP Tasks. A server signals that it needs additional information to complete processing by setting the task status to `input_required`.

**Is SEP-2322 the authoritative description of the protocol?**
No. It reached Final status and is preserved as a historical record of the accepted design. Changes made after finalization appear in the current MCP specification and its changelog.

**How does a client start a task in the proposal's example?**
It includes a `task` object in the params of `tools/call`, as in `"params": {"name": "echo", "task": {"ttl": 60000}}`. The server responds with a task description:

```json
{
  "id": 1,
  "jsonrpc": "2.0",
  "result": {
    "task": {
      "taskId": "echo_dc792e24-01b5-4c0a-abcb-0559848ca3c5",
      "status": "working",
      "statusMessage": "Task has been created for echo tool invocation.",
      "createdAt": "2026-01-27T03:32:48.3148180Z",
      "lastUpdatedAt": "2026-01-27T03:32:48.3148180Z",
      "ttl": 60000,
      "pollInterval": 100
    }
  }
}
```

**Does the workflow depend on Task Status Notifications?**
It does not. The workflow and its example show the client polling with `tasks/get`. Task Status Notifications are optional and go unused there, though the SEP does not rule them out.

**What does the client do once it has sent `tasks/input_response`?**
It continues polling `tasks/get` until the server reports `completed`, and then calls `tasks/result` for the final content.

**Why does `tasks/result` appear twice in the flow?**
The method returns different things at different stages. For a task in `input_required` it delivers the input requests, and for a `completed` task it delivers the final result.